Knowing which filing each company note covers, and what the desk already knows, comes ahead of any search for new filings in the Research Desk's weekly memo run. The agent gets that picture by reading `/companies/` in the desk memory, the shared store where the desk keeps what it has learned. This is step 2 of `research-desk/prompts/memo_task.md`, part of the Claude Managed Agents workshop sample in Anthropic's repository anthropics/cwc-workshops.